`max_characters` has a version requirement. This optional parameter of Claude's text editor tool definition controls truncation when large files are viewed, and it is compatible only with `text_editor_20250728` and later versions of the tool. A definition whose `type` is an earlier version cannot be combined with it. A compatible definition for the Claude API, written as a Python dictionary:

```python
{
    "type": "text_editor_20250728",
    "name": "str_replace_based_edit_tool",
    "max_characters": 10000,
}
```